A script that logs membership changes in Claude Platform workspaces can read the outcome from each Admin API response. After a removal, the Anthropic Python SDK returns an object carrying `user_id`. After an add or an update, the object also reports the role, for instance `workspace_admin` or `workspace_developer`. That role is chosen in the request, made with Admin API credentials, through the `workspace_role` parameter.

```python
import anthropic

client = anthropic.Anthropic()

member = client.organization.workspaces.members.add(
    "wrkspc_01JwQvzr7rXLA5AGx3HKfFUJ",
    user_id="user_01WxYzAbCdEfGhJkMnPqRsTu",
    workspace_role="workspace_developer",
)
print(f"{member.user_id} is now {member.workspace_role}")
```